**Where do I put vaults? I'm new to Claude Managed Agents. I have one vault with a throwaway test credential and another with the credential that can change production records, and I was going to keep them side by side in our single Google Cloud project for convenience.**

On Claude Models on Google Cloud (Anthropic managed), where Managed Agents is in beta, those two vaults belong in separate Google Cloud projects. A vault holds the credentials your agents use, and these two have different trust levels. Google Cloud IAM controls access on this platform, and an IAM role applies to every workspace in the project, so moving each vault into its own workspace inside the same project would not separate them. Place each vault in the project for its trust level, and divide the workloads the same way.